Registration for App Attest, which lets iOS and macOS apps call the Claude API from the device, takes place in the Claude Console at `platform.claude.com/keys/app-integrations`. The person doing it needs the admin role in the Console organization and the Apple Developer Team ID. Clicking **Create app integration** leads to four inputs: a name, the workspace to bill, the Team ID, and one or more bundle IDs, with a maximum of 32. Clicking **Create app integration** again completes it. Apps then use App Attest through the Claude for Foundation Models Swift package, which is in beta.